**Q: I'd like to contribute to MCP. Who's in charge of the security, primitives and SDK areas?**

The Model Context Protocol (MCP) roadmap last updated on 2026-11-16 names the Core Maintainers responsible for each priority area:

- **Agent Identity and Enterprise-Ready Security:** Paul Carleton and Den Delimarsky
- **Improved Primitives:** Kurtis Van Gent, Peter Alexander and Den Delimarsky
- **Improved SDK Developer Experience:** Den Delimarsky and David Soria Parra

Den Delimarsky appears in all three areas. Anyone interested in contributing can reach the responsible Core Maintainers on Discord. If you are considering a Specification Enhancement Proposal (SEP), first identify the priority area that it belongs to and raise it with the relevant Working Group, then bring that group's support with the proposal.